**Auto mode is grayed out on claude.ai/code**

*Auto is gray in my permission mode list and I can't click it. What is it, and how do I enable it?*

Auto is one of the permission modes for a Claude Code cloud session. In this mode a classifier reviews Claude's actions instead of asking you.

When Auto is grayed out on claude.ai/code, select a model that supports auto mode. An Auto option that is missing altogether has a different cause: it appears unless your organization turns off auto mode.

To find the setting at claude.ai/code, open the input box's **+** menu and select **Permission mode**. The other two choices for cloud sessions are Accept edits and Plan.